# Pull request: add a workflow-only invoice agent, prepare the intake agent

**Stack:** Claude Managed Agents (beta), Python SDK, Claude API. The `multiagent_20261001` type and advisor models are unavailable on Amazon Bedrock, so this change cannot be deployed there.

## Change 1: new agent

```python
agent = client.beta.agents.create(
    name="Invoice Checker",
    model="claude-opus-5-6",
    tools=[{"type": "agent_toolset_20260401"}],
    multiagent={
        "type": "multiagent_20261001",
        "workflows": {"type": "enabled"},
        "subagents": {"type": "disabled"},
    },
)
```

The `workflows` entry lets the agent write programs that run many agents in the background. The `subagents` line is deliberate. This type has three separate switches: `workflows` and `subagents` (delegation to listed agents and to agents the agent defines itself) start out enabled, while `advisor` starts out disabled. Without that line, the agent could delegate as well.

## Change 2: existing intake agent

The intake agent already uses this type with `workflows` disabled, and it has a custom tool called `ant__lookup`. Names beginning with `ant__` are reserved, so its updates fail with a 400 error until `tools` is sent without that name. One update therefore renames the tool to `vendor_lookup` and enables `workflows`. The same prefix also gets a new session refused with a 400 error, whether the tool sits on the session's agent or on an agent in either `predefined_agents` list.

## Not included

No advisor model is configured. Adding one later takes an entry beside `workflows` and `subagents`, with a mandatory `model` and no agent list:

```json
"advisor": { "type": "enabled", "model": "claude-opus-5-6" }
```

## Note for testers

Intake sessions that are open now will not gain dynamic workflows. Each one copied the setting at creation, so verify change 2 in a session created after the update.